**The email Claude drafted looked one way in the chat and a bit different once it opened in my Android mail app. Is that a bug, and am I stuck with it?**

It's expected, and you aren't stuck. Your Android apps may format content slightly differently from how Claude for Android displays it in the conversation. Whatever Claude hands over, such as a message, an email or a calendar event, can always be edited in the destination app, meaning the app where it opens, before you send or save it. Read through the pre-filled content there, correct anything that looks off, and then send or save it as you normally would.